**A 10% productivity bump from AI sounds too small to matter. Would DoorDash's CTO agree?**

He would not. Andy Fang, DoorDash's co-founder and CTO, said in an Office Hours interview with Anthropic's Boris Cherny that getting everybody even 10% more productive with AI would be "huge" at a company of DoorDash's scale. For that reason he sees value in raising the floor, meaning lifting productivity across the whole workforce. Fang paired this with a qualification: in knowledge work, he said, there is still a lot of exploration to be done around domain-specific workflows.